**Q: Could you walk me through a typical session with the Agent SDK Development Plugin, from nothing to a running TypeScript agent?**

The plugin's example workflow for a Claude Agent SDK application has five steps. First, create the project:

```bash
/new-sdk-app code-reviewer-agent
```

Second, answer the interactive questions, for instance TypeScript, a coding agent for code review, and a basic agent with common features. Third, the command automatically runs the `agent-sdk-verifier-ts` agent to confirm the setup. Fourth, set the API key and run the agent:

```bash
# Set your API key
echo "ANTHROPIC_API_KEY=your_key_here" > .env

# Run your agent
npm start
```

Fifth, after making changes, ask "Verify my SDK application" to have the project checked again.